**Q: Odd one. Behind our LLM gateway, `/status` in Claude Code shows Auto mode server as `Enabled` both before and after Claude replies, yet the session prints "auto mode's check had no usable answer". What am I missing?**

When the row stays `Enabled` both times but you see `auto mode's check had no usable answer` or `gave no verdict`, work through the gateway in order. Begin with timeouts or buffering that cut responses short. After that, look for anything in the gateway that rewrites the response body. The gateway isn't the only possible culprit: the cause can also sit outside it, a Claude Code hook being one example. Restart Claude Code after each change you make and repeat the test.